Staff at an architecture firm have been copying long cloud Cowork conversations into a shared drive by hand so that project leads can read them later. The firm's developer wants a script to do the collecting.

For Claude Enterprise organizations, the Compliance API offers `GET /v1/compliance/apps/sessions/remote/{session_id}/messages`. Remote sessions are mainly those that run in the cloud in Anthropic-managed environments, and this endpoint returns one session's transcript: user prompts, assistant responses, tool calls, and tool results. It needs a Compliance Access Key with the `read:compliance_user_data` scope, and coverage of some products is in beta.

The script's output will have gaps that the project leads should know about. Thinking blocks and images are left out. Some messages that Claude received do not appear at all. A message with the `user` role was not necessarily written by a person.